A project lead notices that one site keeps scheduling visits late and that implausible values occasionally get typed into the study database. She wants her next protocol to say how such problems are caught and fixed.

These are quality control (QC) procedures, which the clinical-trial-protocol skill in Anthropic's anthropics/healthcare repository places in Section 10.8. For data quality, the eCRF (electronic case report form) runs automated range, consistency and logic edit checks. The system generates queries for out-of-range or inconsistent data, and the site responds with corrections or explanations.

For protocol compliance, all deviations are documented and tracked, and recurring ones call for corrective and preventive actions (CAPA). The skill also has the protocol define quality metrics: query rates, deviation rates, enrollment rates and monitoring findings. These are tracked over time and reviewed at study team meetings.